**I call `$client->models->list()` in PHP with positional arguments and never use betas. Can I skip the Models change in the `2026-10-21` upgrade?**

Not if you pass `workspaceID` or `requestOptions` by position. The Claude PHP SDK for API version `2026-10-21` removes the `betas` parameter from `$client->models->retrieve()` and `$client->models->list()`, so in both methods `workspaceID` and `requestOptions` each move up one place. Check those calls and shift the arguments.

Code that does pass `betas` by name to either method throws `Error: Unknown named parameter $betas`. Beta headers are sent through the beta Models methods instead:

```php
// Before
$page = $client->models->list(betas: [$beta]);

// After
$page = $client->beta->models->list(betas: [$beta]);
```